**Architecture of a Zoom Video SDK app on iOS, as the Zoom plugin describes it**

The Zoom plugin is a partner-built Claude plugin for planning, building and debugging Zoom integrations, kept in the GitHub repository anthropics/knowledge-work-plugins. Its video-sdk skill includes an iOS architecture concept page, at `partner-built/zoom-plugin/skills/video-sdk/ios/concepts/architecture.md`, that lays out six components and the direction in which they connect.

At the front of the app is the user interface, written in SwiftUI or UIKit. The interface talks to a middle layer called the Session Store / Coordinator, and that layer is the one that calls the Zoom Video SDK for iOS. No direct connection runs from the interface to the SDK in this layout.

The store has a second outgoing connection, which concerns tokens. It calls a Token API, and the Token API passes the request on to a component labelled "Server JWT Signer". As the label says, the signing of the JWT (JSON Web Token) takes place on a server.

One connection leads back toward the app. The SDK emits delegate callbacks, which are the calls it makes to report to the app's code, and those callbacks flow into the Session Store / Coordinator. Because the store calls the SDK and the SDK's callbacks return to the store, the two form a loop.

The plugin's design guidance gives the middle layer its purpose in one line: "Use a coordinator/store layer to isolate SDK-specific logic." The arrangement of components matches that advice, since both the calls into the SDK and the callbacks coming out of it meet at the store.